A back end that accepts ordinary Messages API requests from an Apple app, adds `Authorization: Bearer <credential>`, and passes them on to `https://api.anthropic.com` is doing the job needed for relaying Claude traffic. Two kinds of credential fit that header: a Developer API key or a Workload Identity Federation access token. On the Swift side, an app using the beta Claude for Foundation Models package reaches such a relay by setting `auth:` to `.proxied`.